Teaching readers good habits with API keys is the reason a Claude Cookbooks notebook should avoid this line, which is marked "Teaches bad habits":

```python
os.environ["ANTHROPIC_API_KEY"] = "YOUR_ANTHROPIC_API_KEY"
```

Handing the client `api_key=os.getenv('ANTHROPIC_API_KEY')` is also faulted, as redundant. The preferred route stores `ANTHROPIC_API_KEY` in a `.env` file, calls `load_dotenv()` from `dotenv`, and then builds the client with `anthropic.Anthropic()`. These judgments are made in the cookbook-audit skill's style guide in the anthropics/claude-cookbooks repository.